**Q: Before I write a parser, which top-level fields should I expect when I retrieve a federation issuer?**

The example 200 response of the Claude API's Get Federation Issuer endpoint (`GET /v1/organizations/federation_issuers/{federation_issuer_id}`) sets `type` to `"federation_issuer"` and also contains these fields:

- `id`, `name`, `issuer_url`
- `jwks`, `check_jti`, `max_jwt_lifetime_seconds`
- `jwks_polling_disabled_at`, `poll_status`
- `created_at`, `created_by_actor_id`
- `updated_at`, `updated_by_actor_id`
- `archived_at`, `archived_by_actor_id`

Two of them, `jwks` and `poll_status`, are nested objects in that example. The response is a `FederationIssuer` object describing a registered external OIDC identity provider, and fetching it takes an `org:admin` OAuth access token, since Admin API keys are not accepted.